**Q: I only added a domain to `sandbox.network.allowedDomains` in our Claude Code server-managed settings. That key never needs approval, so why are users being re-prompted?**

By itself, `sandbox.network.allowedDomains` does not require approval. Check whether the same delivered settings contain `sandbox.credentials` or `sandbox.network.tlsTerminate`. Both of those act on the allowlist, so a user's approval of either one also covers the `sandbox.network.allowedDomains` entries delivered alongside it. When an administrator adds or removes one of those entries, Claude Code shows the security approval dialog again. This affects sessions where Claude Code asks for approval, such as interactive sessions that fetch the settings with an API key, `CLAUDE_CODE_OAUTH_TOKEN`, or a Claude apps gateway sign-in.